**Worked example: a Claude Tag thread in a shared channel**

This example follows a hypothetical Slack channel, #vendors, under the Claude Tag beta release that Anthropic's Claude changelog announced on October 14, 2026. The channel is shared with another organization, which makes it a Slack Connect channel, the kind of channel that the release added support for.

1. **The starting state.** Letting Claude answer in Slack Connect channels is off by default, so at first Claude does not reply in #vendors.

2. **An admin allows it.** Dana, a Claude Tag admin, lets Claude answer. An Owner could have made the same change.

3. **A voice clip arrives.** Someone posts a voice clip in a thread, and Slack has a transcript of it. Since this release, Claude reads Slack's transcript of a voice clip when Slack has one, so it reads this one. The behavior depends on that condition: the transcript is Slack's, and it has to exist.

4. **A connector action needs approval.** Later in the thread, a connector action requires approval from a user named Ravi. Claude asks him with a card in the thread that offers two choices, Allow once and Deny. Before the release, Claude refused in this situation.

5. **What the others see.** The card is private to Ravi. Dana and everyone else in the thread see only that Claude is waiting on him.

The approval card and the transcript reading were announced as two further changes in the same release as Slack Connect support.